**`maxEffort` and a model's starting level**

The `maxEffort` field, set on an `inferenceModels` entry in Claude Desktop on third-party (3P), caps the effort levels offered for that model, and it can also change where the model starts. Each model normally starts at the effort level that Anthropic recommends for it. When that recommended level is higher than the value of `maxEffort`, the model starts at the cap instead.